For a fantasy role-playing game, a studio wants Claude to write a whole regional lore book in one go. Its C# tool currently asks for a few thousand tokens at a time and glues the pieces together, which leaves visible seams between sections.

A single response can be far longer. On Claude 4+ models the Claude API supports 128k-token output natively, and the Anthropic C# SDK requests it with two choices. First, the `MessageCreateParams` used with `client.Messages` sets the output limit:

```csharp
Model = "claude-opus-5-6",
MaxTokens = 128000,
```

Second, the request is sent through the SDK's streaming path. The call stays on the regular `client.Messages` surface with types from `Anthropic.Models.Messages`, and no `output-128k-*` beta header is attached.